**When initializing the Zoom Video SDK on Linux, which memory setting should raw data use? And is it one setting or several?**

Use heap mode, and set it three times. The video-sdk/linux skill of the Zoom plugin, from Anthropic's knowledge-work-plugins repository, says to always use heap memory mode for raw data. Video, screen share and audio each have their own field on the `ZoomVideoSDKInitParams` object, and all three take `ZoomVideoSDKRawDataMemoryModeHeap`:

```cpp
init_params.videoRawDataMemoryMode = ZoomVideoSDKRawDataMemoryModeHeap;
init_params.shareRawDataMemoryMode = ZoomVideoSDKRawDataMemoryModeHeap;
init_params.audioRawDataMemoryMode = ZoomVideoSDKRawDataMemoryModeHeap;
```

These are set before `init_params` is passed to `sdk->initialize(init_params)`.